The prompt audit saved money on a Sonnet migration without moving accuracy. Anthropic's support-desk evaluation covered the step from Claude Sonnet 4.6 to Claude Sonnet 5, and auditing the prompts reduced the cost per ticket while accuracy held at the same level. The audit identifies prompt text and request code written for a different model, and Claude Code runs it with `/claude-api prompt-audit`.